When was an Anthropic OpenTelemetry destination last reconfigured, or its state last changed? In the Anthropic Terraform provider, the answer is the read-only `updated_at` string of `anthropic_beta_telemetry_destination`. Two events leave this timestamp alone: new delivery results in `delivery_health`, and the addition or removal of one workspace on the destination's list. Two kinds of update move it: one that changes the list of workspaces, and any that sets a request header's value, including a value identical to the previous one.